**PDF and request size error messages in Claude Code**

The PDF and request size error messages in Claude Code were improved in version 2.1.31, released February 4, 2026. After that change, the messages showed the actual limits involved. The two figures reported in that release were 100 pages and 20MB, and both appeared in the error text.